**I have an Admin key with `read:plugins`. I figured I could set `organization_id` to a sister org and list its plugin shares, but I get 404.**

A `read:plugins` key can't read across organizations. On List Plugin Shares (`GET /v1/organizations/plugins/{plugin_id}/shares`) in the Claude Plugins API for Claude Enterprise, pointing `organization_id` at a different organization is reserved for `read:org_audit` or `read:compliance_org_data` keys created for all of a parent organization's linked organizations. Every other key, including yours, may pass only the ID of its own organization, and naming another one returns 404.

One related rule matters when you switch keys: a key that has no organization of its own must pass `organization_id` on every request, so the parameter is not optional for such a key.